A developer at a property-management company has a Node.js back end written in TypeScript. She wants Claude to work through maintenance tickets as an agent, and she has been searching npm for the package that would let her do it.

Claude Managed Agents is reached through the Anthropic TypeScript SDK. She installs it with:

```bash
npm install @anthropic-ai/sdk
```

She then imports the default export and builds a client:

```typescript
import Anthropic from "@anthropic-ai/sdk";

const client = new Anthropic();
```

The Managed Agents calls sit under the client's `beta` namespace. Her project will use three of them early on: `client.beta.agents.create` defines the agent, `client.beta.environments.create` defines the environment that sessions refer to, and `client.beta.sessions.create` starts a session with an existing agent. When she types these calls, the `beta` segment belongs between `client` and the resource name.